**The reply to my tool results opened with a search result, not text. Why?**

*My parser assumes that the first block of every Claude API response is text. It broke after a turn where Claude requested both my tool and web search.*

This order is expected. In that earlier turn, the web search call appeared as a `server_tool_use` block without a result, so it was unfinished. For a server tool that Claude called directly, the API runs it on the request that carries your client `tool_result` blocks, and the next response starts with the server tool's result block.

That follow-up request has two requirements: the user message contains only `tool_result` blocks, and the `tools` array is unchanged. Update the parser to branch on each block's `type` and to accept a server tool result in first position.